`-CAfile` tells `openssl verify` which certificate authority (CA) to test the stored `tls.crt` against during a Claude Enterprise MCP tunnel CA replacement. Any result other than `OK` means you revoke nothing. On Docker Compose, a CA that setup created is checked in the deployment directory:

```bash
sudo openssl verify -no-CApath -no-CAstore -CAfile data/ca.crt data/tls.crt
```

For your own CA, run this from the directory holding the new `ca.crt`, with the deployment directory in place of `/path/to/mcp-tunnel`:

```bash
sudo cat /path/to/mcp-tunnel/data/tls.crt | openssl verify -no-CApath -no-CAstore -CAfile ca.crt
```